**Settings the Enterprise Admin Console supplies on a device with a managed profile**

The Enterprise Admin Console supplies most settings on a Claude Desktop device that uses its configuration while the managed profile sets keys beyond app-behavior keys. These include the inference provider, restrictions, telemetry, and the update, relaunch window, and re-check keys. The profile's values for them don't apply, and neither do its bootstrap server's, even where the console leaves a setting unset. If the app can't reach `api.anthropic.com`, it doesn't fall back to the profile's provider or server.